**Q: What are the first three things the Marketing Rule's general prohibitions forbid, per the Claude for Financial Advisors checklist?**

The SEC compliance checklist in Anthropic's plugin lists seven general prohibitions under Rule 206(4)-1(a), as of July 2026, and says to flag content that runs into any of them. The first three concern material facts:

1. Content that includes an untrue statement of a material fact, or omits a material fact necessary to make the statement not misleading.
2. Content with a material statement of fact that the adviser has no reasonable basis to believe it can substantiate upon SEC demand.
3. Content with information reasonably likely to cause an untrue or misleading implication or inference about a material fact.